**If an MCP server hangs, doesn't the worker report the failure to the agent right away?**

*I wrapped an MCP server for my self-hosted Claude Managed Agents worker and assumed a stuck call would fail fast without any setup.*

It won't fail fast. On a self-hosted worker in Claude Managed Agents (beta), when the MCP client has no timeout, a hung call to a wrapped MCP server turns into an error tool result only once a backstop fires. A backstop here is a fallback limit that eventually ends the call, and until then the call keeps hanging.

The wait depends on the SDK: 325 seconds in Python and Go, about a minute in TypeScript. To get the error sooner, set a timeout on the MCP client yourself.